**Approve once, approve ongoing, or refuse**

When Claude in Chrome asks for access on a website that requires approval for every action, you can answer in three ways: permit one action, grant standing permission if you completely trust the site, or refuse. The matching labels are "Allow this action," "Always allow actions on this site," and "Decline." All three belong to the prompt titled "New permissions required," which paid-plan users see in the extension side panel, Claude Cowork, or Claude Code.